**Our Argo CD sync of the Claude Enterprise MCP tunnel died during setup. Do I just hit Sync again?**

Not yet. Fix the cause, clear what the failed sync left, and only then sync. Read the setup Job's log and correct the error it reports, using the fix listed for that setup error:

```bash
kubectl -n mcp-tunnel logs job/mcp-tunnel-setup
```

Next, delete the setup Job, which also removes its log, along with the service account, role, role binding and network policy that share its name:

```bash
kubectl delete job,sa,role,rolebinding,netpol -n mcp-tunnel \
  --field-selector metadata.name=mcp-tunnel-setup
```

Now start a new sync. These commands assume the default install name, `mcp-tunnel`. If your install uses a different name, substitute it everywhere.